Owners of vintage synthesizers ask a repair bot where to find replacement parts. The saved transcript often shows only Claude's last paragraph, and the earlier findings are missing.

The bot runs a capped loop over `pause_turn`, the Claude Messages API stop reason for a server-tool loop that reached its iteration limit. The last response from such a loop holds only the final part of the turn, and it can still be paused if the cap ran out. To show the whole turn or continue the conversation, keep the paused responses as well. In Python:

```python
parts = []
container_id = None
for _ in range(5):
    response = client.messages.create(
        model="claude-opus-5-6",
        max_tokens=4096,
        messages=messages,
        tools=tools,
        container=container_id,
    )
    parts.append(response)
    if response.stop_reason != "pause_turn":
        break
    messages.append({"role": "assistant", "content": response.content})
    if response.container:
        container_id = response.container.id

still_paused = response.stop_reason == "pause_turn"
```

With Resumable Messages (beta) enabled, continue using the resumption token instead.